**`client.organization.invites.create` and `list` (Anthropic TypeScript SDK)**

`client.organization.invites.create` makes an organization invite in the Anthropic TypeScript SDK. It accepts a params object, calls POST /v1/organizations/invites, and returns an `OrganizationInvite`. The companion method `client.organization.invites.list` reads the organization's invites: it accepts a params object too, calls GET /v1/organizations/invites, and returns an `OrganizationInvitesPage`. The two methods share one path and differ in HTTP verb and return type, which the arrows below indicate.

```
client.organization.invites.create({ ...params }) -> OrganizationInvite
client.organization.invites.list({ ...params }) -> OrganizationInvitesPage
```